"Empty" has an exact meaning for a response on the Claude Messages API: its `content` has no blocks. With async tools, where an application answers a slow call with `status: "running"` and sends the outcome later, the response that ends Claude's turn during a running call can be empty. Such a response should not be added to `messages`. Once a result is ready, the application sends it by the rules for a response that was left out of `messages`, bearing in mind that two results for one call need a response from Claude between them.